**Confining Claude Code's file tools to the working directories**

Anyone who needs Claude Code's file tools to stay inside the working directories should block file-tool reads and writes outside those directories. An allow rule with a wildcard is the wrong instrument for two reasons. Claude Code releases older than v2.1.317 read it as the bare tool name, and newer releases can as well should Anthropic switch off the working-directory limit. This warning applies to file-tool `(*)` allow rules like `Edit(*)`.